A `ThinkingBlock` (full name `Anthropic\Messages\ThinkingBlock`) in the Anthropic PHP SDK exposes two properties with different uses. `$block->thinking` is Claude's reasoning text. `$block->signature` is an opaque string, and when the thinking block is passed back to the Claude API in a multi-turn conversation it must be preserved verbatim. The loop below reads both from `$message`, a response from `$client->messages->create()`.

```php
use Anthropic\Messages\ThinkingBlock;

foreach ($message->content as $block) {
    if ($block instanceof ThinkingBlock) {
        $reasoning = $block->thinking;
        $signature = $block->signature; // preserve verbatim
    }
}
```